**How the Claude for Government Analytics API assigns a request to an hour**

The Analytics API for Claude for Government, a beta HTTP API that returns token usage and estimated cost, counts a request to Claude when the request ends. It places that request in the hour in which the request started. As a result, an hour's figures can still rise after you have read them, including in rows split by hour with `time_bucket_width=1h`.